To see which encryption keys and storage buckets a user profile has for Claude on Google Cloud's Agent Platform, and what status each region is in, a platform sends a GET request that names the profile by its ID:

```
GET /v1/user_profiles/{user_profile_id}/providers/google/data_controls
```

The beta User Profiles API, where platforms register the end customers they serve through the Claude API, lists this call as Get Google-Managed Data Controls.